**Q: Two tools in the Anthropic Python SDK need the same bit of logic. Can I keep it in a private class in the first tool's file? Also, does the order of things in a file matter?**

Move the logic out. CLAUDE.md, the contributor guide of anthropics/anthropic-sdk-python, says that code used by several tools goes in a shared module such as `lib/tools/_files.py`, not in a private class in one tool's file.

Order does matter. The guide asks that a file be arranged by importance: the classes a reader came for go at the top, and small internal helpers go at the bottom.